Priya is writing the dispatcher for a desktop automation prototype. She wants one branch for every keyboard, mouse and screen action that can arrive in a response, and she needs the full list so that none falls through.

In the Claude beta Messages API, that list is `BetaComputerToolUseBlock`, a union type: any value of it is one of 17 action-specific tool use blocks for the computer toolset. Keyboard actions are `key`, `hold_key` and `type`. Pointer actions include `cursor_position`, `mouse_move`, `left_mouse_down`, `left_mouse_up`, `left_click`, `left_click_drag`, `right_click`, `middle_click`, `double_click` and `triple_click`. The remaining members are `scroll`, `wait`, `screenshot` and `zoom`.

Each member has its own type name, such as `BetaComputerHoldKeyToolUseBlock`, and a fixed `name` value, such as `"hold_key"`. Priya can switch on `name` and write 17 cases.